**A parameter fails after a model change or an API version change**

If a Claude API request breaks after a switch to a newer model, that model might be rejecting one of the request's parameters. If it breaks after a move to a newer API version, whichever model it names, the version might have removed the parameter altogether. The scope differs: rejection comes from a particular new model, while removal by version covers all models. Both outcomes can happen to a deprecated parameter, meaning one that no longer applies to current Claude models.